**Odd one: a role with a very tight IAM policy can still open the Cost page on Claude Platform on AWS. Bug?**

That's expected. IAM actions govern a Claude Console page only when the page reads and writes through the AWS gateway. Any page, or piece of a page, that skips the gateway talks to Anthropic directly, and IAM action checks never see those requests.

**Cost** is one of these. So are **Usage**, **Logs**, **Spend limits**, and the **HIPAA compliance** card. Console roles still matter there: **Logs** and the **HIPAA compliance** card need the Admin role, and so does setting monthly limits, while the Developer role includes read access to usage and cost information.